A small team running a security-training simulator has finished looking into some flagged prompts. Their tooling only moves files in and out of cloud storage, and they'd rather not add an API client just to report a finding.

Enterprise Frontier Safeguards (beta) on Claude Platform supports this with a response file. It tells Anthropic that the team investigated a Safety Case (a request to examine a set of messages) and what it found, and it is the way to respond without the Safety Cases API.

The file goes in the Case bucket, at a path that depends on the provider:

```
Amazon S3:            review-responses/<case_id>.json
Google Cloud Storage: <organization ID>/review-responses/<case_id>.json
```

The name must use the Safety Case's `id`, which starts with `rvc_`, and the same ID must appear in the file's `case_id` field.